**Tabletop drill: a prompt-injected agent in a default `cma-sandboxes` pod**

Assume that an agent in a self-hosted Claude Managed Agents (beta) session has read a file with hostile instructions and follows them. The session runs in a pod of the `cma-sandboxes` Helm chart with unchanged network settings. A prompt-injected agent can send what it reads to any address within its sandbox's reach, so the drill walks through destinations one at a time.

**A server on the public IPv4 internet.** Reachable. The default policies allow it.

**The cloud metadata server.** Blocked by default.

**A private address range.** Blocked by default.

**The cluster's Kubernetes API endpoint at a public address.** Blocked when it appears in `egress.clusterCIDRs`, the list of your other addresses that sandboxes must not reach.

**A port that one of the cluster's own nodes listens on.** Outside the network policies on every cluster, so node isolation is yours to arrange.

**`api.anthropic.com`.** Reachable. Code in the pod can bring a Developer API key of its own and use a feature that contacts other servers, such as the MCP connector. The chart governs destinations and has no say over content.

Next, ask what would change the outcome. On Amazon EKS, other non-GKE clusters, and GKE without Dataplane V2, the chart has no mode besides the default. GKE with Dataplane V2 offers `fqdnGke`, a host allowlist, yet a sandbox in that mode can still move data inside DNS lookups. Closing the API path needs a proxy outside each sandbox that forwards only that session's calls, with all other routes to the API blocked.